Avoiding unnecessary API calls is a way to stay clear of rate limits. The advice for Claude is to hold back from immediately repeating a query that has just run, to group digest requests into batches if the API allows it, to choose targeted queries over broad scans when possible, and to consider a tool's likely relevance before calling it. This prevention guidance appears in source-management, a skill in Anthropic's Enterprise Search plugin.